When a caller uploads a media file to the Zoom plugin's Node.js transcription proxy, the file is held in memory by `multer` and then repackaged for Zoom Scribe as a multipart form. Its buffer becomes a Blob in the `file` field under the original filename (`req.file.originalname`), and the settings go in a `config` field as `JSON.stringify(config)`. The code that handles this is the `POST /transcribe` route of the Fast Mode Node Example, declared like so:

```js
const upload = multer({ storage: multer.memoryStorage() });
app.post('/transcribe', upload.single('file'), async (req, res) => {
```